`attested_by`, the person who attested to a control, is filled by the Compliance API's Security posture endpoint only for keys with certain scopes. Either `read:org_audit`, or `read:compliance_org_data` together with `read:compliance_user_data`, is required. A key holding only `read:compliance_user_data` is refused with a 403. When a key has neither `read:compliance_user_data` nor `read:org_audit`, the response sets `comments_status` to `not_permitted`, and every `comment` and every `attested_by` is `null`.